At five each morning, a bakery chain's Rust job asks a Claude agent to draft the day's production plan. The job's first step defines the agent from scratch: name, model, system prompt and tools. After a month, thirty identical agents exist.

That first step is unnecessary. In Claude Managed Agents, a beta feature of Claude Platform, an agent is persistent, so the one made on day one is still there on day thirty. The job should create the agent once, keep its ID, and pass that ID when it starts each morning's session:

```rust
use anthropic::types::beta::sessions::SessionCreateParams;

// agent_id and environment_id were stored earlier
let params = SessionCreateParams::builder()
    .agent(&agent_id)
    .environment_id(&environment_id)
    .build();
let session = client.beta().sessions().create(params).await?;
```

Here `client` is the Rust SDK client. The call to `client.beta().agents().create(...)` leaves the daily path altogether.